**Q: I set `sandbox.ripgrep` in our repo's project settings so that Claude Code's sandbox would use our own ripgrep build. It's being ignored. Why?**

Project settings lost that ability. Claude Code 2.1.232 (August 13, 2026) changed `sandbox.ripgrep` so that it is honored only from user settings, managed settings and settings passed with `--settings`. A project can no longer override the sandbox's ripgrep binary, so move the value to one of those three places.

If you deliver it through server-managed settings, expect a prompt. In that release the managed settings approval dialog began requiring approval for server-managed sandbox binary overrides: `sandbox.bwrapPath`, `sandbox.socatPath` and `sandbox.ripgrep`.